For weeks, the IT volunteer at an animal rescue has left his colleagues' Claude invitations unsent. He feels that two questions need written answers first, and he wonders whether other organizations stall at the same point. Anthropic's description of its on-demand webinar "Claude for Nonprofits: An Admin's Guide to Data Handling and AI Policy" says that they often do: "Many teams hold off inviting staff until someone writes down how Claude handles their data and what staff may use it for." The session does both jobs. On the first question, it gives answers in writing about how Claude handles data on Team and Enterprise. On the second, it presents a one-page AI use policy template. The webinar is meant for the admin in charge of a nonprofit's Claude settings, which is the role that the volunteer holds.